To avoid losing words, the developer of a technical book publishing tool copies every scrap of a cut-off reply into the next request's conversation history, including the few letters at the very end.

Resumable Messages, the Claude API beta enabled with the header `resumption-2026-10-08`, makes that unnecessary, and those scraps must stay out. A paused response reports unfinished output in its own field:

```json
"incomplete_content": [{ "type": "incomplete_text", "text": "An ind", "citations": null }]
```

`incomplete_content` is for information only, so its items must not be sent back in `messages`. The resuming request carries the complete blocks from `content` plus the resumption token from `stop_details.resumption`, which stands for the incomplete block. The API replays that block itself. The publishing tool can still store the fragment on its side, in case it later has to continue without a token.